**When a telemetry destination is turned off, can I tell from Terraform who turned it off?**

Yes. In the Anthropic Terraform provider's `anthropic_beta_telemetry_destinations` data source, each item has a read-only attribute at `items.state.disabled.reason`. It records whether a caller or the API disabled the destination and, when the API did, why.

The attribute has four nested attributes:

- `caller`
- `invalid_address`
- `redirect`
- `sustained_failure`

Terraform does not change a destination's `state`. To enable a destination again after the API has disabled it, use the Console or the API. The provider is in public beta, and future breaking changes may require updates to your configuration.